Thinking that precedes a summary uses up the same token allowance as the summary text. If the two together reach the cap, a request with `compaction={"type": "summarize"}` yields no summary, so the cap needs room for a long one. That holds for on-demand compaction, a Claude API feature in beta under `compact-2026-09-04`, whose documented examples reserve 16,000 tokens for the call. The cap in question is the request's `max_tokens` parameter, called `MaxTokens` in the C# and Go SDKs and `maxTokens` in the Java and PHP SDKs.